Four questions need answers before Claude has a full picture of a tool offered through the Claude Messages API. What does the tool do? In which cases should it be used, and in which cases not? What is the meaning of each parameter? What does the tool not return? A developer answers all four in plain text, aiming for at least three to four sentences, in the `description` field of the tool definition.